Profound, a Claude marketplace plugin for pulling Profound visibility, citation and AI bot visit data, lists two tools on its page. The first is `search_docs` and the second is `execute`. Those two names make up the whole of the Tools list in the Profound marketplace entry.